**Q: If the customer has agreed on price, does crm-autopilot move the deal to a later stage?**

Not in its cleanup example. In that scenario from Anthropic's Small Business plugin, the crm-autopilot skill holds the deal stage as flag-only, meaning it comments on the stage but proposes no change. The made-up deal "Acme Q2 Expansion" sits at "Proposal Sent," and although the customer contact Sarah confirmed the pricing, she said they would sign only after their legal review. No email, meeting or note suggested the deal had moved stage. The skill marks the item "Flag only — no change," and its closing report says the stage was consistent with reality.